**Annotated trace: five moments in one Claude Managed Agents turn (Python SDK)**

Suppose an agent with the `auto` permission policy is asked to tidy a repository. The trace below follows the turn as a Python client sees it through `client.beta.sessions.events`, in the SDK's beta namespace.

**Moment 1: the stream opens, then the message goes out.** This ordering is called stream-first. The send happens inside the `with` block, ahead of the `for` loop:

```python
with client.beta.sessions.events.stream(session_id=session.id) as stream:
    client.beta.sessions.events.send(
        session_id=session.id,
        events=[{"type": "user.message", "content": [{"type": "text", "text": "Tidy the repo"}]}],
    )
    for event in stream:
        ...  # process events
```

A standalone form also exists, in which the `with` block contains only the loop.

**Moment 2: `agent.message` arrives.** Its `event.content` is a list of blocks. The client prints `block.text` for each block whose `type` is `"text"`.

**Moment 3: `agent.tool_use` arrives with `evaluated_permission` equal to `"ask"`.** The `auto` policy made no determination for this call, so the call waits for the client's decision, as a call under `always_ask` would. An `agent.mcp_tool_use` event can pause in the same way. The client replies through `client.beta.sessions.events.send` with this event:

```python
{
    "type": "user.tool_confirmation",
    "tool_use_id": event.id,
    "result": "allow" if approve(event) else "deny",
}
```

`approve()` is the developer's own function. It can ask a person or apply a rule, and it denies when the run is unattended.

**Moment 4: `session.status_idle` with `event.stop_reason.type == "requires_action"`.** The session is waiting on the client, so the loop keeps reading.

**Moment 5: `session.status_idle` with any other stop reason.** Now the loop breaks. Had `session.status_terminated` appeared at any point, it would have ended the loop unconditionally.